A platform engineer at a logistics company wants to know how long each job takes in his self-hosted sandbox, counted from the moment his process picks it up. His current estimate comes from subtracting timestamps in two log lines.

OpenTelemetry spans from the Anthropic SDK give him that duration directly. The environment worker and the work poller are the SDK helpers that claim work items in a self-hosted sandbox. They emit one `anthropic.environment.work` span for each work item. The span starts when a poll returns the work item and ends when the handling of that item ends.

Ten claimed work items therefore produce ten spans, and the length of each span is the handling time for one item. Time before the poll returns the item falls outside the span. The span comes from the CLI and from the SDK in Python, TypeScript, and Go.